**Is there a Zoho Desk listing for Claude, and what is it for?**

Yes. Zoho Desk appears on the Claude marketplace at claude.com/marketplace/plugins/zohodesk, and the page carries an "Add to Claude" option. The listing describes the product in one line: "Zoho Desk MCP Server lets AI assistants access and manage customer support data using natural language." In other words, the connector stands between an AI assistant and the support data kept in Zoho Desk, and a person asks for things in ordinary sentences. The listing covers both reading that data and managing it.